Capacity planning for an app that mostly calls one Claude model should also cover the model that takes over its refused requests. Take requests to Claude Opus 5.5 that list Claude Opus 5 in `fallbacks`: each retry uses up Claude Opus 5's own rate limits, and once those are full, the app gets the refusal instead of an answer. The expected volume of refusals is the figure to size those limits by. This applies to server-side fallback, in beta on the Messages API.